**Q: I've been building against Zoom for a while and assumed the Zoom plugin's main MCP server would offer `list_meetings` and `create_meeting`. It does, doesn't it?**

It didn't when it was probed. The tool reference in the Zoom plugin (`partner-built/zoom-plugin` in anthropics/knowledge-work-plugins) reports that in that probe the main Zoom MCP server did not expose older inferred tool names such as `list_meetings`, `get_meeting`, `create_meeting`, `get_user_profile`, `list_available_tools` or `get_tool_details`. The tools it lists for that server are `get_meeting_assets`, `search_meetings`, `get_recording_resource` and `recordings_list`. Since the finding comes from a probe, call the MCP protocol's `tools/list` to see what the live server offers now; the reference treats that response as authoritative.